**Q: I borrowed the `route` function from the Cookbook and named my routes "Billing" and "Technical." The lookup doesn't find them. What did I miss?**

Your capital letters are the problem. The Python `route` sample in the December 2024 Claude Cookbook notebook "Basic workflows" trims whitespace from the model's selection and lowercases it, then indexes the dictionary directly:

```python
route_key = extract_xml(route_response, "selection").strip().lower()
selected_prompt = routes[route_key]
```

`extract_xml` is the notebook's helper for reading the text inside a named tag, in this case `<selection>`. Even when the model replies "Billing," `route_key` ends up as `billing`, which doesn't equal your key. Rename the keys of `routes` to lowercase, such as `billing` and `technical`, and they will match. The function is a concept sample, not production code.